**Q: I have to set up registers for our shops and also tidy our catalog records. Which agents in the StoreConnect Agent Skills plugin fit those two jobs?**

They go to two different agents in the StoreConnect Agent Skills plugin for Claude. Registers belong to `sc-pos-developer`, which configures and extends StoreConnect point of sale (POS). Its scope includes outlets, registers, payments, fulfillment, layouts, views, actions, printing, sync and hardware. Catalog records belong to `sc-salesforce-manager`, which manages StoreConnect records and relationships. That agent works through connected StoreConnect tools or Salesforce data tooling, and it is meant for data operations on store content, catalog, theme and configuration.